**Reading guide: sorting the claims about Millennium's digital risk analyst**

Anthropic's August 6, 2026 article on the digital risk analyst it is co-developing with Millennium, an alternative investment management firm, mixes several kinds of statement. The analyst is an AI teammate built with Claude for Millennium's risk managers.

**Background.** The article says investment firms have used technology for decades to improve how they measure risk, and that practice moved from traditional assessments to more complex real-time scenario analysis.

**Description of the tool.** The analyst retains and recalls information over time and uses reasoning capabilities to help explain daily risk changes. Its findings are not final on their own: Millennium's human risk managers validate and enrich them.

**Ongoing activity.** Millennium runs Anthropic's latest Claude models through pressure tests in its internal AI lab, against ambitious use cases.

**An executive's capability claim.** Peter Nolan, Anthropic's Head of Asset and Wealth Management, said Claude can reason through risk positions, explain daily changes and carry what it learned into the next question. He named no model version.

**Forward-looking statements.** Nolan said risk managers will deliver automated recommendations using frontier intelligence, and he presented saving time as a goal. Belinda Neal, Anthropic's Managing Director, Financial Services, said the sector needs AI that people can trust in complex, demanding environments, and that the work with Millennium's risk teams will show how AI can inform risk managers' daily analysis.